**Q: My Python script throws `NotFoundError` on Claude Models on Google Cloud (Anthropic managed). I assumed that means we haven't been given access to the model. Should I go ask for it?**

Look at the `model` value in your request first. The service returns an HTTP 404 `not_found_error`, which the SDK client raises as `NotFoundError`, when you request a model that your Anthropic organization doesn't have access to. A model ID that doesn't exist produces exactly the same error, so a typo looks just like missing access. Compare your string with the real ID, such as `claude-opus-5-5`, since this service uses the same model IDs as the Claude API. If the ID is correct, Anthropic Support handles questions about models and API errors.